In Anthropic's anthropics/claude-for-legal repository, the litigation-legal plugin's /chronology skill has Claude compare a newly built matter timeline with the existing `chronology.md`. That diff covers three kinds of change. New events are those that have appeared since the last build. Modified entries are existing events that have gained new sources. Removed entries form the third group; the skill calls them rare and tells Claude to note why each one was removed.